**Exporting telemetry over OTLP from Claude Desktop on 3P**

An administrator setting up OpenTelemetry Protocol (OTLP) export from Claude Desktop on 3P (third-party deployments) works in the Telemetry & updates category. The endpoint goes in `otlpEndpoint`, the protocol in `otlpProtocol`, and headers in `otlpHeaders`, with a headers helper script named in `otlpHeadersHelper`. Collector authentication is `otlpAuthMode`, resource attributes are `otlpResourceAttributes`, and the desktop telemetry export level is `otlpDesktopLogLevel`. The nearby "Tags" setting is `usageTags`. Every one of these keys has the Admin Console badge.